During a repository cleanup, Yusuf, a DevOps engineer, plans to delete old release branches. Some of them are named in his Claude Code plugin marketplace, and he worries that installs will break.

It depends on the entry and the host. In `marketplace.json`, `github`, `url`, and `git-subdir` plugin sources accept `ref`, a branch or tag, and `sha`, a full commit SHA. With both set, Claude Code checks out `sha`. On most git hosts, including GitHub, GitLab, and Bitbucket, installation then succeeds even after the `ref` is deleted upstream, provided the commit is still reachable from the repository.

Some servers, AWS CodeCommit among them, don't support fetching commits by SHA. There the `ref` must still exist, and the pinned commit must be reachable from it. Yusuf keeps those branches on CodeCommit, and elsewhere confirms each pinned commit stays reachable before deleting.